An IT administrator supports four teams whose workflows reach Claude in different ways, and she is unsure which of them need a key line in their YAML. In the Claude Code GitHub Action, the `anthropic_api_key` input holds a Claude API key, and whether it is required depends on the route:

- **Claude API**: required, unless the workflow uses `claude_code_oauth_token` or workload identity federation.
- **Amazon Bedrock, Google Cloud's Agent Platform, or Microsoft Foundry**: not needed.
- **LLM gateway**: the credential goes in the step's `env` block.

The team calling the Claude API with a key writes:

```yaml
- uses: anthropics/claude-code-action@v1
  with:
    anthropic_api_key: ${{ secrets.ANTHROPIC_API_KEY }}
```

The key is stored as a GitHub Secret and referenced from the workflow. API keys and OAuth tokens should never be committed directly to the repository.